**Moving a federated workload from Kubernetes identity to Okta**

Switching identity providers can add code. Consider a service that reaches the Claude API through Workload Identity Federation and relies on Kubernetes for its identity token. As with AWS and Google Cloud, the token is already in the runtime, supplied by a projected file or a local metadata endpoint. If the team adopts Okta instead, that delivery stops applying. The service now needs its own request for a JWT, which it then hands to the Anthropic SDK as the identity token. The request goes to Okta's token endpoint, `/v1/token`.